**Task guide: editing, translating and tidying with the PDF.net plugin for Claude**

This guide starts from what a user of the PDF.net plugin for Claude wants to do and points to the feature or tool names in the plugin's marketplace listing that relate to it. Tools are matched to tasks by their names.

**A date is wrong or a form is blank.** The plugin edits PDFs in place, including changing text, fixing dates and filling forms, so the file does not go to Word and back. Its four editor-related tools are `open_pdf_document_editor`, `describe_editor_pages`, `apply_editor_command` and `open_in_web_editor`.

**The document is needed in another language.** According to the listing, the plugin translates full documents while keeping the layout.

**The library is disorganized.** The plugin organizes the user's pdf.net library into folders. The tool names tied to this work are `create_folder`, `move_resource`, `rename_resource` and `delete_resource`.

**A file has to be located.** Two tools have names about browsing and searching: `list_document_tree` and `find_in_documents`. A third, `open_pdf_document_manager`, refers to a document manager.

**A file has to come in or go out.** The plugin includes `import_file_from_url` and `download_pdf_document`.

One more tool, `get_profile`, completes the group of ten library and file tools, which also covers every name in the last three entries above.